**Giving a service account workspace membership, and checking it**

To make a service account a member of a workspace, a program POSTs to `/v1/organizations/service_accounts/{service_account_id}/workspaces` and receives a `BetaServiceAccountWorkspaceMember`. To review the account's memberships, it GETs that path and receives a `BetaServiceAccountWorkspaceMembersPageCursor`. With the Anthropic TypeScript SDK, both requests start from the service account ID, through the beta methods `add` and `list` of `client.beta.organization.serviceAccounts.workspaces`.

```ts
// client: SDK client; params: request parameters
client.beta.organization.serviceAccounts.workspaces.add(serviceAccountID, { ...params });  // POST
client.beta.organization.serviceAccounts.workspaces.list(serviceAccountID, { ...params }); // GET
```